Amara works on a PHP newsletter tool that calls Claude from several files. She has begun a small class of her own to hold model names in one place, so that nobody on the team has to retype them.

The Anthropic SDK for PHP already supplies such names. Its `Anthropic\Messages\Model` carries model constants, for example `Model::CLAUDE_OPUS_5_6`, and a constant can be passed directly as the `model` argument of `$client->messages->create()`. Amara imports `Model` and uses it in the call:

```php
<?php

use Anthropic\Client;
use Anthropic\Messages\Model;

$client = new Client(apiKey: getenv('ANTHROPIC_API_KEY') ?: 'my-anthropic-api-key');

$message = $client->messages->create(
  maxTokens: 1024,
  messages: [['role' => 'user', 'content' => 'Suggest a subject line about spring planting.']],
  model: Model::CLAUDE_OPUS_5_6,
);
```

`Model` sits in the `Anthropic\Messages` namespace, while `Client` sits directly under `Anthropic`, so each gets its own `use` line.